Getting buy-in over Slack can be done with one document that opens with a demo GIF and gathers the prototype, the spec and the implementation notes (the agent's record of decisions made while building). Claude does the packaging on request. This is what Anthropic's Thariq Shihipar asks for in the sample prompt that illustrates the pitches and explainers pattern of "A field guide to Claude Fable 5: Finding your unknowns," dated July 6, 2026.